**I build agents, and I'm curious whether Descript had to rework Underlord's harness to benefit from a newer Claude model. What happened when they upgraded?**

No rework was needed for the upgrade Descript described. When Descript moved Underlord, its video editing agent, from Claude Opus 4.5 to Claude Opus 4.6, quality metrics improved across the board on offline evals, and the agent harness was left unchanged. That result supported Descript's thesis: building a generalized agent with broad context and low-level tools would let the company ride improvements in frontier model intelligence. Before Underlord, Descript had relied on hard-coded pipelines for specific tasks.